**Q: Plan mode is read-only, right? I launched Claude Code in my terminal with bypass permissions enabled, switched to plan mode, and Claude edited a file without asking.**

Plan mode doesn't hold Claude to reading in that setup. In interactive terminal sessions where bypass permissions are available, Claude can edit files and run most shell commands in plan mode without a permission prompt.

Two checks remain by default: your explicit ask rules and the critical-path removal check, which covers commands such as `rm -rf /`. Outside an interactive terminal, for example in `-p` runs, Agent SDK sessions, or the VS Code extension's chat panel, plan mode keeps its blocks.